`error.type` is the field in a Compliance API error body that client code should match on, together with the HTTP status code. Both the status codes and the type values, such as `permission_error` or `invalid_request_error`, are part of the API contract. The neighboring `error.message` string carries no such guarantee: it is stable enough to copy into a runbook, but its wording might change over time.